**Building a dashboard for a multi-turn Claude agent. Is there a simple signal that warns me when prompt caching regresses?**

Track cache-read share. In an agent loop, cache reads should account for most of the input tokens, and three fields in each Claude API response's `usage` show whether they do. Put `cache_read_input_tokens` on one side and `input_tokens` plus `cache_creation_input_tokens` on the other.

When the first number is small next to the second, investigate two things. Confirm that caching is engaged on those requests at all. Then confirm that the prompt prefix, the repeated opening part of the prompt, stays the same from one request to the next.